`claude plugin marketplace add <source>` is the Claude Code command for re-adding each plugin marketplace after you reset a broken registry. The registry is `~/.claude/plugins/known_marketplaces.json`. Try repairing it first: correct the JSON, or fix the entries that the error message names as not matching the registry schema. When repair isn't possible, delete the file or overwrite its contents with `{}`, and then run the command once for every marketplace:

```bash
claude plugin marketplace add <source>
```